**Two engineers look for the advice in a session log**

Priya's agent on Claude Managed Agents (beta, header `managed-agents-2026-04-01`) had `claude-opus-5-6` as its advisor, the model that the primary thread consults mid-turn. Advisor models aren't available on Amazon Bedrock.

**Priya:** I filtered the session's event stream for `agent.tool_use` and found no advisor call.

**Tom:** A consultation never emits one. The platform spawns the advisor thread and composes its input, so the agent sends nothing, and the session stream has no `agent.thread_message_sent` for it either.

**Priya:** What do I filter on?

**Tom:** The reserved name `anthropic.advisor`. Lifecycle events carry it as `agent_name`, and the delivery carries it as `from_agent_name`. Typically you get `session.thread_created`, `session.thread_status_running`, the advice as `agent.thread_message_received`, `session.thread_status_idle` with `stop_reason: end_turn`, then `session.thread_status_terminated`. The thread ends itself when the consultation completes.

**Priya:** Could one of my own agents have that name?

**Tom:** Not in `subagents.predefined_agents` or `workflows.predefined_agents` while the advisor is enabled. That request gets a 400 validation error, and the advisor can't be listed there either.

**Priya:** I found the delivery, but it holds only `[{"type": "redacted"}]`. Will the advisor thread's own events show more?

**Tom:** The advice is listed there too, as `agent.thread_message_sent`. But `claude-opus-5-6` returns redacted results, and the placeholder appears on every client surface.

**Priya:** And its reasoning?

**Tom:** Advisor thinking is never surfaced. For readable advice, switch to an advisor that returns plaintext, such as Claude Opus 4.8. Check the advisor tool's model compatibility table first, because some agent models pair only with redacted-result advisors.